Phrases like "try harder" and "keep this light" are scattered through the prompts of a beekeeping advice app, because its developer wants different treatment for routine calendar questions and for diagnosing a failing hive. The app has just moved to Claude Opus 5 (`claude-opus-5`).

The setting to reach for is effort. When Claude Opus 5 was released on July 24, 2026, effort was named the primary control for steering it, and the model supported the whole ladder of five levels: `low`, `medium`, `high`, `xhigh` and `max`. The top level, `max`, is intended for capability-critical work, so the hive diagnosis is the candidate for it, while calendar questions can use a lower level.

One limit applies on Claude Opus 5: thinking can be disabled only at `high` or below.